Adaptive thinking, the Claude Platform feature that has Claude determine its own amount of reasoning, by default thinks as much as the request and the model's default effort call for. Leave that in place until your own tests reveal too much or too little thinking. Symptoms that justify a change include:

- lengthy reasoning on requests that don't need it
- a quick, shallow answer where care was required
- a conversation in which just some of the turns are hard